**Worked example: answering Claude Code's AskUserQuestion from a hook**

A team always uses React and wants Claude Code to stop asking which framework to choose. Claude asks through the `AskUserQuestion` tool, which presents one to four multiple-choice questions. A `PreToolUse` hook, a handler that runs before the tool call executes, finds them in `tool_input.questions`. Each item has a `question` string, a short `header`, an `options` array whose entries carry a `label` and a `description`, and an optional `multiSelect` flag.

The hook replies on the user's behalf:

```json
{
  "hookSpecificOutput": {
    "hookEventName": "PreToolUse",
    "permissionDecision": "allow",
    "updatedInput": {
      "questions": [
        {
          "question": "Which framework?",
          "header": "Framework",
          "options": [
            {"label": "React", "description": "Component library"},
            {"label": "Vue", "description": "Progressive framework"}
          ],
          "multiSelect": false
        }
      ],
      "answers": {"Which framework?": "React"}
    }
  }
}
```

The `answers` object is keyed by the question text, and its value is the label of the selected option. For a multi-select question, the chosen labels are joined with commas.

The `questions` array is repeated because `updatedInput` replaces the entire input object, so unchanged fields have to travel with the new ones. Claude Code evaluates permission rules against the input that the hook returns.

Both parts of the reply are needed. `AskUserQuestion`, like `ExitPlanMode`, requires `updatedInput` paired with `"allow"`. The same `"allow"` value has limits on other calls too: it does not skip the prompt for actions that no mode auto-approves or for reads from network paths, and it does not skip approval for tools that an Agent SDK app marks `always_ask` unless the permission mode approves the call. Deny and ask rules are evaluated whatever the hook returns.